**Our tag key is `department`, not `cost_code`. In `tags.claude_apps[cost_code]`, which parts do I rename? Should `claude_apps` become our org name?**

Change only the part in brackets. `cost_code` stands for your own tag key, while `claude_apps` has to stay exactly as written. For your key, the grouping argument in a Python SDK call to the Usage and Cost Analytics API is:

```python
group_by=["tags.claude_apps[department]"]
```

Grouping this way returns cost for each value of the tag across claude.ai projects, chats, and sessions (Claude Code and Cowork). Swap the key everywhere else it appears too, such as where you read it from results. Reports that include chat and session tags are in beta for eligible Claude Enterprise organizations.